Three scroll-wheel notches is how far the browser `scroll` tool in the Claude Messages API moves by default. A call that needs a different distance can ask for anywhere between 1 and 10 notches, with 1 as the minimum and 10 as the maximum. The optional field that sets this count is `scroll_amount`, shown here at its upper limit.

```json
{
  "scroll_direction": "up",
  "target": { "type": "coordinate", "x": 200, "y": 150 },
  "scroll_amount": 10
}
```